# How to start an MCP server project with the MCP Python SDK (version 2)

These steps produce an MCP server with no tools yet, ready for you to add the functions that Claude will call. The example server is named `rooms` and points at a fictional room booking API.

**1. Install the SDK.** The MCP Python SDK is the official Python library for MCP. Create a new virtual environment with Python 3.11 or later, then run:

```bash
pip install "mcp[cli]"
```

**2. Create `server.py`.**

```python
from datetime import date
from typing import Any

import httpx2
from mcp.server import MCPServer
from mcp.server.mcpserver.exceptions import ToolError
from mcp.types import ToolAnnotations

mcp = MCPServer("rooms")

api = httpx2.AsyncClient(base_url="https://booking.example.com")

# your tools go here

if __name__ == "__main__":
    mcp.run()
```

**3. Know what each part does.** `MCPServer("rooms")` creates the server, and `mcp.run()` starts it. Your tools go between those two lines and use the `mcp` variable. Two imports are there for the tools you will write: `ToolError` comes from `mcp.server.mcpserver.exceptions`, and `ToolAnnotations` comes from `mcp.types`. The `httpx2` HTTP library ships with the SDK, and the `api` client is the connection that tools use to call the backend.

**4. Understand how it runs.** `mcp.run()` starts the server over stdio, which is short for standard input and output. An app such as Claude Code launches the server as a program on the same computer. The app writes messages to the server's standard input and reads the replies from its standard output.

Because the booking API is made up, tools that call `booking.example.com` can't be run. The SDK's getting started guide has an example that you can run.